A novelist texts herself through Claude Code to collect research notes, then copies the replies into her drafts. Every reply ends with an extra line she has to delete, and she wants to know where it comes from.

The iMessage plugin for Claude Code adds that line on purpose. By default it appends `\nSent by Claude` to outbound messages, which is a line break followed by the words "Sent by Claude". The behavior is controlled by the environment variable `IMESSAGE_APPEND_SIGNATURE`, whose default is `true`. To stop the signature, she sets the variable to `false`:

```sh
IMESSAGE_APPEND_SIGNATURE=false
```

The variable is optional. The plugin installs with no environment variables required, and leaving this one unset keeps the signature on outgoing texts.